Lucia, a recruiter, types questions the way she speaks, often loosely. She wonders how one casual sentence can work against chat, email and shared files, and what happens on a day when one of those tools cannot be reached.

The Search Strategy skill, one of three skills in Anthropic's Enterprise Search plugin, covers those concerns. Its job is query decomposition and source-specific translation. It breaks a natural language question into targeted searches per source, handles ambiguity in the question, and falls back gracefully when sources are unavailable.

The plugin's README illustrates per-source searches with a question about when a team decided to switch to Postgres:

```
~~chat → #engineering, #infrastructure for "postgres" "switch" "decision"
~~email → threads with "postgres" in subject
~~cloud storage → docs mentioning database migration
```

Labels such as `~~chat` are placeholders for categories of tool.